Two schemas merged for one value can be rejected by Claude structured outputs even when they agree with each other. Here the second entry holds another combination directly, which returns a 400 error:

```json
{
  "allOf": [
    { "type": "string" },
    { "allOf": [{ "type": "string" }] }
  ]
}
```

A `$ref` or `anyOf` directly inside one of two or more entries fails as well, and so do entries that conflict, for instance through different `type` values. These are the exceptions to `allOf` support in JSON outputs and strict tools. Some rules and limits vary on Claude 5.5 and earlier models.